"Additional Technical Measures" is the first of three safeguard areas in Anthropic's Guidelines for Organizations Serving Minors. It says that an organization whose product incorporates Anthropic's API(s) and serves minors should implement additional safety features tailored to its own use case. The reasoning is that the organization is best situated to understand the specific ways its end users may interact with a product that incorporates Anthropic's services.